**Custom role assigned, but the member still can't open Security posture**

*I set a custom role's Security posture row to Can view and assigned the role to a group. One person in the group is an Admin and still can't see the page. Shouldn't the custom role add to what Admin gives him?*

It doesn't work that way for this page. A custom role opens the Security posture page in claude.ai only for members whose role type, as shown on the Members page, is **Custom**. A member with any other role type, **User** and **Admin** being two examples, gets no access to the page from custom roles. Check his entry on the Members page: as long as it says **Admin**, the custom role's **Can view** setting does nothing for him.